**Q: Is there a Claude Code hook for when it gives up waiting on a usage limit?**

The `Notification` matcher `quota_auto_resume_disabled` (Claude Code v2.1.234 or later) covers it. It fires when Claude Code ends its wait for a claude.ai usage limit without continuing your task, for one of these reasons:

- During a wait Claude Code started on its own, `autoContinueAtUsageLimit` turned off or the reset moved more than 24 hours away.
- The continued task kept hitting the limit.
- The continuation was blocked before it reached the model.

Ending the wait yourself doesn't trigger it. Pressing `Esc` or `Ctrl+C`, or picking **Don't continue automatically**, produces no `quota_auto_resume_disabled` notification.